**Failure modes in always-on agents and the design that addresses them**

An always-on agent works in brief runs, indefinitely, and without direct supervision. Anthropic's guide "Building always-on agents," dated November 13, 2026, describes an architecture that handles the following problems.

**Competing runs and lost events.** When each event source calls the agent directly, two simultaneous events can start competing runs, and a crash can lose an event entirely. The remedy is the event inbox, a durable list that webhooks, scheduled tasks, background jobs and every other source write to. A single worker then starts runs from it without losing or duplicating events.

**A worker that dies mid-run.** The inbox should be the source of truth. A woken worker pulls the latest events from it first, so a replacement worker can pick up the same event and retry.

**Several replies to one burst of messages.** The worker should batch pending events. Several consecutive user messages can be merged into one run, and the agent answers once.

**Timers bypassing the inbox.** A timer doesn't initiate a run on its own. A scheduler, usually a background service, polls the timer store at a fixed interval and finds what is due. It marks follow-ups (deadlines the agent set for itself) as done and moves schedules (recurring tasks) to their next occurrence. Then it adds an event to the inbox and wakes the worker. Teams can build this service or use a durable execution engine.

**Memory that disappears with the worker.** Continuity across disjointed runs depends on memory, which should have its own store. In Claude Code's auto memory and the Messages API's memory tool, memory is a directory of files. An always-on agent should map those directories to durable storage, usually a database or object store.